To see precisely which tool name, description and JSON schema are sent in an API call, a developer working with Anthropic's macOS demo of Claude computer use can read them in the project's own code. The computer-use-best-practices quickstart in anthropics/claude-quickstarts defines explicitly each computer-use and browser-use tool shown to the model, and those full specifications are kept in `computer_use/tools/`.